A developer who wants to reach Claude Haiku 4.5 through Amazon Bedrock's InvokeModel API or its Converse API can do so, because the model is offered on the endpoint that hosts both of them. That endpoint is named `bedrock-runtime`. It is a second form of Bedrock availability: Claude Haiku 4.5, the legacy Haiku model released October 15, 2025, is on the main Amazon Bedrock offering as well.